In a first-party Claude Code session with telemetry turned off, an MCP server may complete its connection only after the conversation has begun. Version 2.1.269, dated September 11, 2026, removed the tool-search round trip in that situation, so the server was ready for use on the turn that followed. The improvement applied to servers marked `alwaysLoad`.